**Q: Does the main session in math-proof's siege mode switch to the deep workers when it senses the attempt is stuck?**

It does not. In the siege skill (`/math-proof:siege`), the choice of worker is made purely by round number, never by the orchestrating session's own view of how the attempt is going. The dividing line is ESC_ROUND, the round from which higher-effort workers take over. A round's wave, meaning its batch of parallel workers, and any re-runs of that wave use `math-proof-worker` in rounds before ESC_ROUND. In round ESC_ROUND and every later round, they use `math-proof-worker-deep`. Judge steps use a separate sub-agent, `math-proof-judge`, whatever the round.